**Total beginner question: my users upload photos of whiteboards. Is Claude Opus 4.5 text-only, or can it work with those?**

Photos are fine as input. Claude Opus 4.5 accepts both text and images, so you can send a whiteboard photo along with a written instruction such as "list the action items shown here."

What comes back is text. The model's modality is text and images in, text out, so plan for a written list or description in the response and not a new picture. Because this sounds like a fresh project, keep in mind that Claude Opus 4.5 is deprecated and retires on January 22, 2027. Claude Opus 5.6 is the recommended replacement.